`otlpEndpoint` is the URL that an administrator configures for OpenTelemetry export in Claude Desktop on third-party (3P). When OpenTelemetry export is configured, the perimeter firewall must allow the host of this URL. Unlike the fixed hosts that use HTTPS on port 443, `otlpEndpoint` can name another port and can use plain `http://`. The allowlist exported from the in-app **Egress** section shows such an entry in the form `host:port`.